**Q: Plain articles work with Claude's web fetch, but a single-page app that draws everything in JavaScript doesn't. Is there a setting I missed?**

You have reached a current limit of the tool: web fetch does not support websites that are dynamically rendered with JavaScript.

For pages that need a real browser, whether for JavaScript rendering, clicking or filling forms, consider the browser use tool. It divides the work differently. Web fetch is a server tool that the Claude API runs for you, while browser use is a client tool. Your application drives the browser, then returns page text or screenshots to Claude as tool results. Expect to operate the browser on your side for that app, and keep web fetch for the ordinary articles.